Anthropic's Privacy Policy describes how Anthropic collects, uses and shares personal information when it acts as a data controller in providing Claude services to a university. Its reach has a limit in Claude for Education. Where Anthropic acts as the data processor, neither the Privacy Policy nor the Anthropic Consumer Terms of Service applies to use of the Claude for Education plan.